**I'm parsing entry bundles from the Access Transparency log. If I hit a version byte I don't recognize, can I parse it as the newest version I know?**

Reject it. A verifier that reads leaf entries from the Claude Compliance API's transparency log (beta), whether out of an entry bundle of consecutive leaves or elsewhere, refuses an unknown version byte. It likewise refuses a leaf whose `type` is anything other than the two Access Transparency types, `anthropic_access` and `cmek_preserve`.

The version byte is how the format evolves. New fields, new event types, and changes to the rules all ship under a new byte, so an unfamiliar one can signal rules your parser doesn't implement. Existing leaves never re-hash, so your handling of `0x01` and `0x02` entries stays valid when another version arrives.